An Argo CD prune could delete the certificate authority (CA) Secret of a Claude Enterprise MCP tunnel if that Secret were listed in the Application's manifests. Installs using **Your own CA** avoid this by keeping `tunnel-ca` outside them. A different problem, one of order, affects the setup token: the stack's setup component has already run by the time Argo CD applies the manifests. The setup token's Secret, `tunnel-setup`, therefore stays out of the Application's manifests too.